**Q: We mostly use AI for emails and report summaries. I figured that's where a company like TAMKO got its value too. Did it?**

No, and its CEO argues against that focus. David Humphreys of TAMKO Building Products told Anthropic that the company's experience at its Columbus, Kansas, plant taught it that the real value of AI is in improving the processes that run the business, not in office productivity. In his words, "If you're using AI mostly to write emails and summarize reports, you're leaving money on the table."

Following that view, the roofing manufacturer picked four business levers with the biggest payback: reliability, inventory, R&D and pricing. At the time of the interview, Humphreys reported results for the first three and said pricing was where TAMKO was headed next.